Prompt caching on the Claude API reprices the part of a request that is already cached to the model's cache-read rate, a small fraction of the base input price. In Anthropic's published measurements it was the largest single cost lever on every model and benchmark tested. For agent loops, which resend the whole growing conversation on each turn, it cut cost several-fold when cache hit rates were high. These results give a direction and rough size, and a project's own savings need to be measured.